Someone on a property-management team uploaded a revision of the agent's maintenance-triage instructions from the wrong draft. The developer wants to remove that single bad revision and is wary of wiping out the whole package by mistake.

The package is a custom skill, a set of agent instructions used with Claude Managed Agents, and each revision is a version. The Claude Platform Skills API has two separate delete operations, told apart by the path:

```
DELETE /v1/skills/{id}/versions/{version}
DELETE /v1/skills/{id}
```

The first line is Delete Version, which targets one specific version of a skill, and it is the one this developer needs. The second is Delete Skill, which targets the skill itself. To identify the faulty version beforehand, the developer can call `GET /v1/skills/{id}/versions` and then fill that version into the first path.